Kwame has Claude re-running a playtest repeatedly while another job writes collision code. He has learned the icon colors, but the two rows also start with different symbols, and one shows a timer counting down.

In Claude Code's agent view (research preview, `claude agents`), an icon's shape carries a meaning separate from its color. `✻`, or the animated `✽`, means the session's process is running or the session needs your input. `✢` marks a `/loop` session, which runs on a schedule, while it sleeps between iterations. Its row shows the run count and a countdown.

```text
Working
  ✽ collision detection       Adding swept-AABB checks to CollisionSystem   2m
  ✢ playtest level 3          all checkpoints cleared ×12                in 4m
```

Kwame's playtest has run twelve times and is sleeping, with four minutes left on its countdown.